**Q: `compaction` plus `context_management` in one request body: allowed?**

No. On the Claude API, the on-demand `compaction` field (beta `compact-2026-09-04`), which asks for a signed summary of the messages you send, must not appear in the same request as `context_management`. If shared code adds `context_management` to every call, remove it when you build the compaction request. In Python:

```python
body = dict(previous_request_body)
body.pop("context_management", None)
body["compaction"] = {"type": "summarize"}
```

The compaction request should otherwise carry exactly the `messages` of a request you already sent, on the conversation's model and under its `system`, `tools` and `thinking` settings. It must also leave out `output_config.format`, `stop_sequences`, and a `tool_choice` of type `any` or `tool`, which the API rejects on a compaction request.